# How to give a Managed Agent tools, skills and an MCP server

This guide covers the CreateAgent request in Claude Managed Agents (beta, header `managed-agents-2026-04-01`). The goal is an agent that works with spreadsheets, reaches GitHub over MCP and has the web tools turned off.

**1. Add the toolset.** An entry of type `agent_toolset_20260401` goes in `tools`. Its `default_config` sets the default permission policy, and its `configs` list switches off individual tools by name.

**2. Attach skills.** Each item in `skills` is either an Anthropic skill, with type `anthropic`, or a custom skill, with type `custom`.

**3. Declare the MCP server.** An item in `mcp_servers` gives a type, a URL and a name that no other server on the agent uses.

```json
{
  "name": "Spreadsheet helper",
  "model": "claude-opus-5-6",
  "tools": [
    {
      "type": "agent_toolset_20260401",
      "default_config": { "permission_policy": { "type": "auto" } },
      "configs": [
        { "name": "web_fetch", "enabled": false },
        { "name": "web_search", "enabled": false }
      ]
    }
  ],
  "skills": [
    { "type": "anthropic", "skill_id": "xlsx" },
    { "type": "custom", "skill_id": "skill_abc123", "version": "1" }
  ],
  "mcp_servers": [
    { "type": "url", "name": "github", "url": "https://api.githubcopilot.com/mcp/" }
  ]
}
```

**4. Check the counts.** One agent holds up to 256 `tools`, 500 `skills` and 20 `mcp_servers`. If you add `metadata`, keep it to 16 pairs, with keys of 64 characters or fewer and values of 512 or fewer.

**5. Supply credentials when you start a session.** The server declaration above contains no secret. MCP auth comes from vault credentials, which a session receives through the optional `vault_ids` array on CreateSession, for example `"vault_ids": ["vlt_abc123"]`. The same array also supplies vault credentials that take the form of environment variables.